**Q: First time asking Claude for a task tracker. What should I tell it to capture for each task?**

Spell out the fields in your prompt in Claude.ai, and Claude will look for them in your connected tools. A useful set covers ownership, state, obstacles and context:

```
For each task, I need to see:
- Who owns it and what they're working on
- Current status (not started, in progress, blocked, done)
- Any blockers and how long they've been stuck
- Notes from their updates about plans and challenges
```

Listing the four status values gives every row the same vocabulary. Asking how long a blocker has lasted makes stalled work visible, for example a teammate who has been waiting on an API spec for 4 days.